**Q: I have a claude.ai subscription with connectors set up, but they vanished from Claude Code after I switched to an API key. I still pay for the subscription, so shouldn't they load?**

Having the subscription isn't enough. In Claude Code, MCP connectors from claude.ai load only when your claude.ai subscription is the active authentication method. Once you authenticate with an Anthropic Console API key, or through a provider such as Amazon Bedrock or Microsoft Foundry, that condition is no longer met and those connectors don't load.

The limit applies to the claude.ai connectors specifically. MCP servers as a Claude Code feature work on every provider. To get the connectors back, make the claude.ai sign-in your active authentication method again.